Before saving a conversation summary to his database, Diego's helpdesk bot trims whitespace and corrects spelling in it. When the stored summary goes back to Claude, the call is rejected with HTTP 400.

That summary is a `compaction` block, and the Claude API's Messages API (`POST /v1/messages`) checks such a block when it is sent back. Three values of `error.details.error_code` describe what failed:

- `compaction_content_mismatch`: the block's `content` differs from the text that its `signature` recorded.
- `compaction_signature_invalid`: the `signature` does not verify.
- `compaction_tool_changes_mismatch`: the block's `tool_changes` differs from what was returned with the block.

Diego's text cleanup matches the first case, because the edited `content` no longer equals the recorded text. His storage code needs to leave `content`, `signature` and `tool_changes` as the API returned them.